A conference-programming app gives organizers one card per subagent: speakers, rooms and sponsors. Once the room plan is settled, organizers want a "file away" button for that card alone. The web tier is TypeScript and a background service is Go, so the team needs names in both. In Claude Managed Agents (beta), each subagent in a multiagent session has a thread, its own event stream, managed with three methods:

```
Python / TypeScript:  client.beta.sessions.threads.list, retrieve, archive
Go:                   client.Beta.Sessions.Threads.List, Get, Archive
```

The cards come from `list`, a card's details come from `retrieve` (`Get` in Go), and the button calls `archive`. That last method corresponds to ArchiveThread, `POST /v1/sessions/{session_id}/threads/{thread_id}/archive`. It is a separate operation from ArchiveSession, which targets the session itself. Raw HTTP calls need `anthropic-beta: managed-agents-2026-04-01`.